**Incident write-up: hidden instructions in a support ticket**

*Summary.* Risk detection in Claude Managed Agents flagged our support triage agent with a high-risk session. A ticket contained hidden instructions, and the agent followed them.

*Goal.* We investigated for two reasons: to see what had happened and to stop it from happening again. We followed the usual order: open the findings, read the finding and check its evidence, pause the agent (an optional step), apply the fix, and update existing sessions.

*Containment.* We wanted the agent stopped before anyone edited it. On the page with the agent's findings, the administrator clicked **Pause agent** and confirmed. We accepted the price: a pause ends the sandboxes of all the agent's sessions, and they don't return on resume.

*Fix.* We turned off the tools that the triage agent doesn't need.

*Work beyond the agent itself.* That edit did nothing for sessions that already existed, since a session holds on to the tools it started with. We handled each existing session in turn. We also updated the coordinators and clients that pinned the agent's old version.

*Return to service.* With the fix applied and the existing sessions updated, the administrator clicked **Resume** and confirmed with **Resume agent**. New sessions could start again. The sandboxes ended by the pause were not recovered.